**Forum thread: "Should I give up on `ant auth login` and paste in a key?"**

**Post.** My Ruby recipe converter calls the Claude API through the `anthropic` gem. I signed in with `ant auth login` and created the client with no arguments. It worked all morning, and now every call returns a 401. Is the fix to put my API key in the constructor?

**Accepted reply.** Keep the constructor you have. This is the preferred form for local development:

```ruby
client = Anthropic::Client.new
```

With no arguments it resolves credentials from the environment: `ANTHROPIC_API_KEY`, or `ANTHROPIC_AUTH_TOKEN`, or a profile made by `ant auth login`. The other form, `Anthropic::Client.new(api_key: "your-api-key")`, exists for cases where you must inject one specific key. A 401 on a sign-in is not such a case, and keys should not be hardcoded.

The cause is a limit of the gem. Through at least version 2.22.0, it reads an `ant` sign-in but never renews it. Run `ant auth status` and look at the `expires` time. Once that time has passed, calls from the gem fail with a 401, even though the sign-in itself is still good.

Work through these in order and stop when the calls succeed:

1. Run `ant models list`, which renews the sign-in.
2. If that command fails, sign in again with `ant auth login`.
3. If the 401 continues, check whether `ant` and the gem are reading different folders. `XDG_CONFIG_HOME` is the setting to look at.

**Follow-up from the poster.** Step 1 fixed it. The `expires` time had passed during lunch.